A developer at an accounting software vendor sends five new add-ons for the finance team's Slack assistant. The request fails with `400`, and none of the five appears, not even the four that she expected to pass.

Update Bundle Plugins in the Claude Tag API (beta, Claude Enterprise only) is all or nothing. It checks each added plugin, meaning one that the Bundle doesn't already hold, and stores nothing if it refuses any. A Bundle here is the set of access attached to Slack channels or workspaces. A plugin that fails a condition for adding returns `400` with `plugin_not_available`.

Plugins already in the Bundle aren't checked, so they aren't the cause. She can drop or fix the failing addition and resend. If every addition fails, note that organizations with restricted changes might be unable to add any plugin.